# One command, read piece by piece: MCP tunnel setup with a setup token

Of the three ways to get a certificate for the proxy in a Claude Enterprise MCP tunnel on Docker Compose, "Setup token" asks the least of you. The stack's setup component creates both the certificate authority (CA) and the server certificate, and it adds the CA through the tunnel certificate API, which is in beta. In "Your own CA" you create the CA and setup reads it from `data/own-ca`. In "Your own server certificate" you issue the certificate and setup never runs. Either of those two begins with revoking any setup token that the tunnel already has and checking the tunnel's CAs.

The setup token path is a single bash or zsh command, run from the deployment directory:

```bash
(
  printf 'Setup token: '; read -rs API_TOKEN; echo
  export API_TOKEN
  docker compose run --rm -T -e API_TOKEN setup </dev/null
)
```

- The parentheses run everything in a subshell.
- `printf` and `read -rs` show a prompt, where you paste the token that an Owner created.
- `export` and `-e API_TOKEN` hand the token to the `setup` service.

Setup writes its CA and the proxy's server certificate to `data/`. When it finds a CA there already, it keeps that CA.

Success looks like a log that ends with `init completed successfully`, the same line that the "Your own CA" option produces. After a failure, leave `data/` in place, correct the setup error, and repeat the command. Once setup passes, ask an Owner to revoke the token, because its holder can add or revoke a CA on the tunnel until it is revoked or expires.